On days when staging is down, the deploy bot for a fitness tracking app prints a traceback from its worker thread and then sits there. The exception ended the thread before anything went back to the agent.

A custom tool call in a Claude Managed Agents session (beta, header `managed-agents-2026-04-01`) stays open until it has a result, so a failure has to be reported as well. The client catches the exception and sends a `user.custom_tool_result` with `is_error` set to `True`. In Python, where `run_deploy` is the team's own code and `call_id` is the `id` of the `agent.custom_tool_use` event:

```python
def deploy(call_id: str, tool_input: dict[str, object]) -> None:
    try:
        text, is_error = run_deploy(tool_input), False
    except Exception as error:
        text, is_error = f"Deploy failed: {error}", True
    client.beta.sessions.events.send(
        session_id,
        events=[
            {
                "type": "user.custom_tool_result",
                "custom_tool_use_id": call_id,
                "content": [{"type": "text", "text": text}],
                "is_error": is_error,
            },
        ],
    )
```

Success and failure both reach the send call.